A translation service runs Claude through Amazon Bedrock for some clients and through Claude Models on Google Cloud (Google managed) for others. A developer wrote one internal checklist for letting clients control where safety data is kept and assumed it would cover both clouds.

It needs two versions. Enterprise Frontier Safeguards (EFS) stores an eligible customer's safety data in a bucket that the vendor or the customer holds, and offering it to customers is in beta on both platforms, each with its own route:

- On Amazon Bedrock, follow "Offer Enterprise Frontier Safeguards on Amazon Bedrock," which covers both applying and setting up.
- On Claude Models on Google Cloud (Google managed), use the Google Cloud setup steps for platforms. They replace the standard setup steps.

With a Business Associate Agreement (BAA) with Anthropic, EFS is not currently available on either platform.